Exchange listing, fiscal year end and filer status are the first details that Anthropic's corporate-legal plugin collects about a public company. The exchange choices offered are NYSE, Nasdaq or other, and the filer categories are large accelerated, accelerated and non-accelerated. These answers end up in the plugin config under the heading `## Public Company`. The questions belong to a 3–4 minute segment that is skipped unless the module is active: Part 2P, the Public Company module of the claude-for-legal cold-start-interview skill.